Two headers are needed for some features of the Zoom Video SDK on the web, although basic functionality has treated them as elective as of v1.11.2. One sets the opener policy and the other sets the embedder policy:

```
Cross-Origin-Opener-Policy: same-origin
Cross-Origin-Embedder-Policy: require-corp
```

These are called the SharedArrayBuffer headers in "Known Limitations & Quirks", a reference that ships with the partner-built Zoom plugin in Anthropic's knowledge-work-plugins GitHub repository.